**Surely a too-big screenshot just comes back as a tool error that Claude can retry around?**

It's more serious than that: the run ends. The Claude API rejects any image that exceeds the model's limits, and the beta computer toolset in the Python and TypeScript SDKs neither inspects nor resizes what your driver returns. Your driver has to scale every image itself, the `zoom` results as well as the full screenshots.

Plan for long sessions too. As screenshots accumulate, a single request can contain more than 20 images. Past that count, the API applies a stricter limit to each image in the request, so a size that was accepted early in the run can be rejected later on.